An internal developer portal told Claude a few minutes ago that a test suite had started. The suite is finished now, and the developer needs a way to attach the outcome to that earlier request.

Async tools on the Claude API handle this with a late result. The call was first answered with `"status": "running"`. To deliver the outcome, add a `tool_result` block to the next `user` message and reuse the earlier call's `tool_use_id`:

```json
{
  "type": "tool_result",
  "tool_use_id": "toolu_01",
  "content": "227 passed, 1 failed: test_login"
}
```

This is the final result, so it needs no `status`. Send nothing more for the call afterward: if the runner prints a cleanup line later, drop it. A late result is also still tool output. Handle it as untrusted, even when it repeats the job ID from the running result.